**Q: I've maintained other open source projects. In MCP, can a single Core Maintainer overrule a component maintainer's decision, and what else does that group handle?**

The veto belongs to the group. SEP-932, the Specification Enhancement Proposal from 2025-07-08 that established governance for the Model Context Protocol (MCP), let Core Maintainers veto Maintainer decisions by majority vote. Maintainers are the people responsible for specific components such as SDKs or documentation.

Core Maintainers are also responsible for protocol evolution and project direction, and they meet bi-weekly for decisions. A deep understanding of the MCP specification is required for the role. The proposal did not name the members and pointed to the project's governance documentation for the current list. As a Final, historical record, SEP-932 does not reflect later changes.